The release checklist for a veterinary clinic's note-drafting tool has a line that reads "turn on content screening later, then write handling for it." The tool calls the Messages API today, and an agent version on Managed Agents is planned.

That step can't be put off. Classifier refusals, where a safety check on the request or response declines it, are "Always on" for both the Messages API and Managed Agents. They apply to select models, and their status depends on the API: on the Claude API, they are Available for the Messages API and Beta for Managed Agents.

Handling therefore belongs in the first release. With the Messages API, the code checks for `stop_reason` equal to `refusal` before reading content. In Managed Agents, a refusal ends the turn and the session goes idle, and the idle event's `stop_reason` or `stop_details` has the type `refusal`.